**An environment key fails on Claude Models on Google Cloud**

Generating an environment key in the Console gets a worker nowhere on Claude Models on Google Cloud (Anthropic managed), where such keys don't work. A worker for a `self_hosted` Claude Managed Agents (beta) environment uses Google Cloud credentials there, plus a role on the project. Granting `roles/claude.admin` would succeed but brings organization-level access with it. The role that is required is `roles/claude.user`.